**What is the Constant Contact thing in the Claude marketplace actually for?**

It is an app for building email campaigns. The Constant Contact app appears in the Claude marketplace at claude.com/marketplace/plugins/constant-contact, under the tagline "Chat.Preview.Send." According to its listing, the app takes you from an email idea to a polished, ready-to-send campaign. The three words of the tagline match the steps the listing describes: you talk through the email you want in chat, you look at a live preview of it, and you send it to your audience through a Constant Contact account. The listing page has an "Add to Claude" link.